A board-game rules helper needs an agent plus a service account for its deploys, and its author would like a single `terraform apply` to cover both despite the different permissions.

When the workspace already exists, the Anthropic Terraform provider (`anthropics/anthropic`, in beta) can manage organization resources and Claude Managed Agents resources in one configuration on the Claude API. The author adds a second provider block with an alias, whose `profile` names the organization-level profile:

```hcl
provider "anthropic" {
  organization_id = var.organization_id
}

provider "anthropic" {
  alias           = "admin"
  organization_id = var.organization_id
  profile         = "admin"
}
```

Every organization resource and data source, such as `anthropic_service_account`, then sets `provider = anthropic.admin`. The agent stays on the unaliased block, which at a terminal uses the active profile, so that must be the workspace login.